# A note to a new teammate about missing projects in the Claude Compliance API

You asked why our inventory tool shows "unconfirmed" for a project that returns a 404. The Claude Compliance API sends `No project is found with the provided id.` (type `not_found_error`) from the project detail, attachments, and collaborators endpoints when an ID does not exist or the project was deleted. It can send the same thing for a project that still exists, because the API doesn't return every project in the new projects experience.

Better evidence comes from the Activity Feed, the API's record of events. It continues to expose a project's lifecycle events after the project has disappeared, so look for recent `claude_project_created` and `claude_project_deleted` activities. Be careful with the absence of the second one. When the organization's retention policy removes a project, no `claude_project_deleted` activity is recorded, so a feed without that event is consistent with both a living project and a deleted one.

Text project documents, whose IDs start with `claude_proj_doc_`, are easier to settle as long as the project is readable. Ask for the project's current attachments:

```text
GET /v1/compliance/apps/projects/{project_id}/attachments
```

A document that is absent from the result has been deleted. If metadata is all you need at that point, find its `claude_project_document_uploaded` activity record. That record tells you who uploaded the document, when the upload happened, and which project received it. It does not hold the document's name, so the tool cannot fill in its name column from that record.